**Code tab preview stopped loading external content**

*Since our admins touched the network settings in Claude for Government, pages in my Claude Desktop Code tab preview can't pull in outside resources. They say the list is empty, so how can it block anything?*

An empty list still counts. On Claude Desktop 6.6395.0 or later, **Allowed network hosts**, the list of hostnames that tools may reach, also restricts the Code tab's preview. As soon as your agency saves a list at any level that applies to you, even one with no entries, previewed pages load content only from the listed hosts and `localhost`.

With an empty saved list, that leaves `localhost` alone. Ask your administrators to add the hostnames that your previewed pages load content from.